`allowedMcpServers` is a Claude Code managed setting that permits only approved MCP (Model Context Protocol) servers, matched by name, command or URL pattern. Its counterpart `deniedMcpServers` blocks specific servers. Setting `allowManagedMcpServersOnly` to `true` makes the managed allowlist the only one that applies, while deny lists still merge from all sources.

```json
{
  "allowedMcpServers": [{"serverName": "github"}],
  "deniedMcpServers": [{"serverName": "filesystem"}],
  "allowManagedMcpServersOnly": true
}
```